A `[PENDING]` marker in `~/.claude/plugins/config/claude-for-legal/ip-legal/CLAUDE.md` means the setup interview was paused before that field was answered; it is a different marker from `[PLACEHOLDER]`. Such a partial configuration also opens with this comment, naming where setup stopped:

```
<!-- SETUP PAUSED AT: [section name] — run /ip-legal:cold-start-interview to resume -->
```

The file is saved in this state when a user says "pause", "stop" or "let me come back to this" during the `cold-start-interview` skill of Anthropic's ip-legal plugin.